**Q: Some lines in my Claude API batch results say "canceled" or "expired". I figured there would be an error message or partial output attached, but I can't find any. Is my download broken?**

Your file is fine. A `BetaMessageBatchCanceledResult` has `type: "canceled"` and a `BetaMessageBatchExpiredResult` has `type: "expired"`, and in both cases `type` is the only field in the result. There is no `message` and no `error`. These two values give the reason that processing of the request was not attempted. Complete lines look like this:

```json
{"custom_id": "review-3", "result": {"type": "canceled"}}
{"custom_id": "review-4", "result": {"type": "expired"}}
```

The `custom_id` on each line still tells you which requests in the Message Batch were left unprocessed.